**Which call shows one customer's Enterprise Frontier Safeguards status?**

Retrieve that customer's user profile from the Claude API:

```
GET /v1/user_profiles/{id}
```

The Enterprise Frontier Safeguards (EFS) status is in the response's `programs.efs` field. C# and Go code spells the same field `Programs.Efs`. If you're looking for its definition in the API reference, search for `user_profile_efs_program` on `user_profiles`, since that is the name it appears under there. This lookup is for platforms that offer EFS to their own customers, and it has to be the single-profile retrieval, because listing user profiles leaves the field empty.